Lena, an infrastructure architect, is sketching next year's storage plan. Her company's security team is enrolled with Anthropic for advanced work with Claude, and she wonders whether the retained data could sit in the cloud environment that her group already runs.

Enterprise Frontier Safeguards (EFS) addresses this. Data retention is required in the Cyber Verification Program, Anthropic's program for verified security professionals, apart from certain legacy exemptions. Once EFS is generally available, eligible organizations can store data in cloud infrastructure they control. Lena's plan should treat that storage as dependent on both general availability and her company's eligibility.

Companies can apply for EFS now, using the form in the Verification Portal at portal.anthropic.com/programs/efs-application. Individuals follow another path: an independent researcher, for example, can register interest at claude.com/form/enterprise-frontier-safeguards. Since Lena's employer is a company, the Verification Portal form is the one it should use.